**Q: Our Claude Code runner logged a repo-settings violation but started the session anyway. Bug?**

That's the default behavior. The repo-settings guard scans each repository's committed settings, and `--confine-repo-settings` picks its mode:

- `warn`, the default, logs a violation and still spawns the session.
- `enforce` refuses the session.
- `off` disables the scan.

When hardening for production, choose `enforce`. Note that `--trust-workspace` doesn't switch the guard off; the guard runs regardless of that flag. It also doesn't cover hooks, `.mcp.json` or Bash rules. These flags belong to runners in Claude Code self-hosted environments, which are in public beta on Team and Enterprise plans.